**Two AWS-looking extras exist for the `anthropic` pip package, `bedrock` and `aws`. Aliases?**

They are separate extras for separate integrations in the Anthropic Python SDK. The `bedrock` extra adds support for Amazon Bedrock, and the `aws` extra adds support for Claude Platform on AWS. An extra is the name in square brackets that you add to the package name when installing with pip. Pick the one that matches the service through which your application reaches Claude:

```bash
# Amazon Bedrock
pip install "anthropic[bedrock]"

# Claude Platform on AWS
pip install "anthropic[aws]"
```

A team that uses Bedrock installs the first line even though Bedrock is an Amazon service, because `aws` refers specifically to Claude Platform on AWS.